**The Authorized state in the Zoom Apps SDK**

Authorized is the last of the three guest mode states in the Zoom Apps SDK, following Unauthenticated and Authenticated. It covers users who have authorized the app. For these users, `getUserContext`, the SDK call that reports on the current user, returns full user data, and the app can use all APIs. The Zoom plugin's guest mode example in Anthropic's `knowledge-work-plugins` repository gives this description.

```javascript
const user = await zoomSdk.getUserContext();
```